**For a coding agent on Claude Opus 4.7 or Claude Opus 4.8, is the default effort already the recommended one?**

No. Both models default to `high`, yet coding and agentic use cases should begin at `xhigh`. You only get `xhigh` by setting the effort parameter, which controls token spending, yourself. In the Messages API Python SDK that means passing `output_config={"effort": "xhigh"}`, which overrides the default.

Most other work that is sensitive to intelligence fits `high`. On Claude Opus 4.7, `medium` suits cost-sensitive workloads, and `max` is justified only if evals reveal measurable headroom at `xhigh`. On Claude Opus 4.8, drop to `medium` or `low` only once you have measured that quality holds there.